**Our contracts all live in Ironclad. Can I just ask Claude about them in normal English?**

Yes. Ironclad's MCP server, which powers the Ironclad Contracts plugin in the Claude marketplace, lets Claude search your Ironclad contract repository and your workflows using plain language. You describe what you're after in an ordinary sentence, such as "which MSAs are expiring in the next 90 days", and the search runs against your Ironclad data. According to Ironclad, you get back the right contracts and answers instantly. The search covers workflows as well as the repository, and the results you see are scoped to your own permissions.